An incident responder reviews a case in which an agent passed its check at the start of a session, was hijacked midway, and kept its access until the session ended. Anthropic's guide "Zero Trust for AI agents" describes a permission model aimed at this: continuous authorization with real-time policy evaluation. It belongs to the Advanced tier, which is aspirational for most organizations and the baseline for high-risk deployments or stringent regulatory requirements. Authorization is evaluated at each action, not once at session start. Threat intelligence and behavioral analytics are integrated into the decisions, and access is revoked immediately when risk indicators change. The guide explains that re-evaluating access periodically allows a compromised agent to have its credentials revoked the moment it fails a challenge.